**`previews.pop(event.id, None)` in the `agent.message` branch**

`previews.pop(event.id, None)` removes a finished preview from the developer's snapshot map when the buffered `agent.message` arrives on a Claude Managed Agents (beta) stream. In the Python SDK, the popped value goes to `accumulate_managed_agents_event` along with the event, and the client renders the content of the result. The buffered event is the record, so it both replaces and closes the preview that shares its `id`.

```python
match event.type:
    case "agent.message":
        preview = accumulate_managed_agents_event(
            previews.pop(event.id, None), event
        )
        text = "".join(block.text for block in preview.content)
        print(f"{event.id} {text!r}")
```